In `/claude-api hillclimb`, the workflow that repeatedly runs a fixed eval, reads the failures and changes a Claude-powered app, mid-run grader drift names a fault in scoring rather than in the app. Either the rubric is subtly wrong for one feature, or the canonical answer (the reference that outputs are judged against) has gone stale. No implausible leap in the score announces it. What appears instead is one feature that refuses to move, whatever content is added for it.